Email invitations outside your organization, the Claude artifact setting that lets users invite outside people by email, has a different default on each plan: on for Team, off for Enterprise. Certain organizations can't invite outside people at all. These include organizations with HIPAA-ready configurations, customer-managed encryption keys (CMEK), education or K-12 terms, zero data retention with redaction, or a hybrid deployment.